Getting a new credential approved at a regional energy utility takes weeks, so a reporting developer hesitates when asked to add a table of Claude add-ons to a monthly summary. The job already holds a Compliance Access Key that it uses to read the organization's effective settings.

That key may be sufficient. `read:compliance_org_data` is the Compliance API's scope for effective settings and organization metadata (names, types, roles, and groups). While the Compliance API is on, the scope also grants every `GET` endpoint of the Plugins API, so no second key is needed:

```http
GET /v1/organizations/plugins
x-api-key: <Compliance Access Key>
anthropic-version: 2026-10-21
```

The access is conditional on the Compliance API being on, and it includes neither marketplace validation nor any write. The Plugins API itself is limited to Claude Enterprise organizations; Claude Console organizations and those with HIPAA readiness enabled cannot use it.